`mongodb-query-optimizer` is a skill in the MongoDB Atlas (Managed MCP) plugin for Claude that helps with MongoDB query optimization and indexing. Its description sets a condition on when it applies: only when the user asks for optimization or performance. Example requests given there include "How do I optimize this query?", "How do I index this?", and "Why is this query slow?"